`This row can't be approved here` appears on a row of the **Recently blocked** tab, in the `/permissions` dialog of Claude Code's terminal interface. It marks an action blocked by the auto mode classifier whose row can't show all of its command or input, and the tab offers no approval for such an action. If you intended the action, tell Claude so in your next message, and Claude may try it again.